**Q: Writing a Python worker to run inside the sandbox. I figured `AsyncAnthropic` always needs a key, so which one do I give it?**

None. Inside a per-session self-hosted sandbox for Claude Managed Agents (beta), you create `AsyncAnthropic()` empty and wrap it in `EnvironmentWorker`, imported from `anthropic.lib.environments`. Called without arguments, `handle_item()` picks up the `ANTHROPIC_*` variables that your launcher forwarded and authenticates with `ANTHROPIC_WORK_SECRET`, the credential Anthropic issued for this session.

```python
import asyncio
from anthropic import AsyncAnthropic
from anthropic.lib.environments import EnvironmentWorker

async def main() -> None:
    async with AsyncAnthropic() as client:
        worker = EnvironmentWorker(client, workdir="/workspace")
        await worker.handle_item()

asyncio.run(main())
```

Running on the secret alone takes Python SDK 1.5.0 or later. For container stops, run `handle_item()` as a task and cancel it on `SIGINT` and `SIGTERM`.